While building a code-review bot in PHP, a developer looks for somewhere in the agent's definition to put the GitHub token, and considers pasting it into the server address or the prompt.

Claude Managed Agents splits this into parts. The agent declares the MCP server, the external server that supplies its GitHub tools, by name and URL with no authentication. Credentials for that URL go in a vault, a store of credentials. The session, one running conversation with the agent, attaches the vault. With Claude PHP SDK 1.0.0 or later:

```php
use Anthropic\Beta\Agents\BetaManagedAgentsURLMCPServerParams;

// Goes in the agent's mcpServers: no auth here
$server = BetaManagedAgentsURLMCPServerParams::with(
    name: 'github',
    url: 'https://api.githubcopilot.com/mcp/',
);

// The session attaches the vault holding the credential
$session = $client->beta->sessions->create(
    agent: $agent->id,
    environmentID: $environment->id,
    asyncTools: ['type' => 'enabled'],
    vaultIDs: [$vault->id],
);
```

The token therefore belongs in the vault, and neither the URL nor the prompt needs it.